**Q: My Claude API key is scoped to the whole organization. How do I tell the `ant` CLI which workspace a request is for?**

Pass the global `--workspace-id` flag with the workspace's ID, which starts with `wrkspc_`. The CLI sends that value as the `anthropic-workspace-id` header, which is meant for API keys scoped to the organization.

```bash
ant models list --workspace-id wrkspc_...
```

Setting the `ANTHROPIC_WORKSPACE_ID` environment variable has the same effect, which is handy when you don't want to repeat the flag on each command.

Watch for one naming overlap. Admin API commands define their own `--workspace-id` flag, and on those commands the value identifies the workspace that the command manages.